A code reviewer is reading a teammate's sign-in flow and wants to know what happens when a user first clicks the link to add the app. The code comes from the Hello World Zoom App in the Zoom plugin, a partner-built Claude plugin in anthropics/knowledge-work-plugins. Its `/install` route creates three values: a secret verifier, a challenge hashed from that verifier, and a random state.

```javascript
const verifier = crypto.randomBytes(32).toString('hex');
const challenge = crypto.createHash('sha256').update(verifier).digest('base64url');
const state = crypto.randomBytes(16).toString('hex');

req.session.codeVerifier = verifier;
req.session.state = state;
```

The verifier and state are saved in the session because the `/auth` callback needs both later. The route then redirects to `https://zoom.us/oauth/authorize` with `client_id`, `response_type=code`, `redirect_uri`, `code_challenge`, `code_challenge_method=S256` and `state`. That URL carries the challenge, while the verifier is held back until the token exchange.